Two submissions are waiting for Tomasz, who owns a manufacturer's Claude Enterprise organization. The first is a good quoting workflow that its author proposed for the whole company, though only the sales staff need it. The second has instructions that name a retired product line.

Both can be settled from the "Requests" tab in Organization settings > Plugins & skills. After opening a skill or plugin request, the reviewer chooses how the item is offered and who gets it, either everyone or specific groups. The submitter's proposed offering comes preselected, and the reviewer is free to change it.

For the quoting skill, Tomasz changes the audience to the sales group and clicks "Approve," which publishes it. For the outdated one, he clicks "Request changes" and adds a note for the person who submitted it, explaining which product names need correcting.